**HTTP 400 from Delete RBAC Group**

A 400 status on an attempt to delete an RBAC Group through the Claude API does not by itself say which error occurred, since the endpoint has two specific codes with that status. Reading `error.details.error_code` in the response body tells them apart: the value may be `rbac_group_grants_owner_access` or `rbac_group_owner_access_unconfirmed`. General HTTP errors remain possible as well. Delete RBAC Group is part of the RBAC Groups API, available only to Claude Enterprise organizations.